**How to finish a report before delivering it**

These steps reflect what the report-builder skill in Anthropic's Small Business plugin tells Claude to do when a report breaks figures down by group, such as sales by location.

1. **Keep inactive groups visible.** A location that sold nothing still gets a row, showing zero and a short note. The skill reasons that a zero is information, while a missing row is noise that leads the owner to assume the data is broken and go looking.

```
Sales by location:
  Salem      USD 18,200
  Eugene     USD 19,000
  Portland   USD 0        (no sales recorded this period)
```

2. **Treat missing data differently from a zero.** When a figure could not be retrieved, it is shown as "n/a" with the reason, for example that QuickBooks payroll accounts were unavailable on this run. Claude is told never to estimate it, round toward a guess, or silently reuse last period's number.

3. **Add up the rows.** Before delivery, check that the grouped rows tie to the total, meaning that they sum to it. If they genuinely do not, state the size of the gap and its cause, such as unallocated invoices with no location set. An owner who adds the columns and reaches a different number stops trusting every later report, and the skill holds that naming the gap builds more trust than hiding it.

4. **Put the conclusion first.** Open with the one sentence that matters, three headline metrics and three findings. Everything else belongs in the workbook. Owners ask for a report because they want a decision, and a wall of numbers hands the analysis back to them.